**We've hosted the Claude Agent SDK behind one egress proxy with a single allowlist for all tenants. Filesystem isolation is done. Anything left on the network side?**

Yes: make the outbound policy per tenant. An egress proxy controls the traffic leaving your containers, and a multi-tenant Claude Agent SDK deployment should apply separate rules there for each tenant. Examples include distinct outbound IPs, distinct credentials, or distinct domain allowlists. The purpose is to ensure that a compromised tenant cannot exfiltrate data by way of another tenant's outbound policy. These rules live at the proxy, so they apply whether your application uses the TypeScript or the Python SDK.